The google-docs-meeting-decisions skill is included in Google Docs Skills - Automations.app, a plugin in the Claude marketplace made by Automations.app. It works on meeting notes that are kept in Google Docs. According to the plugin's listing, the skill extracts three kinds of item from those notes: decisions, proposals and follow-up actions.